After a restart, Ines's support console has lost track of a consent prompt that an agent raised. She needs to know whether someone answered it or whether to show it again.

The prompt is an MCP elicitation (an `agent.mcp_elicitation` event) in a Managed Agents session on Amazon Bedrock (beta). A logged 200 response from Send Events cannot settle the question, because it does not show that an answer was applied. She checks two things:

1. She searches the session's event list, not a child thread's, for an event with that `mcp_elicitation_id`. That event holds the applied answer.
2. If no such event exists, she reads the latest status event of each thread that is not `terminated`. The elicitation still waits only if its id is in `stop_reason.event_ids` of one of those events.

If the id is in neither place, the elicitation is no longer waiting.